# Worked example: a lifecycle hook that needs session token claims behind the Agent Proxy

A team runs Claude Code self-hosted runners and has a lifecycle hook that decodes the session token to read its claims. After the team gives the runners the address of a self-hosted Agent Proxy, the hook reports:

```text
decode-token error: this is a proxy session token
```

**Reading the message.** This result is expected. A runner with the proxy's address registers through the proxy by default, and then the runner and its sessions hold tokens that work only through an Agent Proxy for their environment, although some tokens also work without it. The session's token here is one that works only through the proxy.

**Deciding.** Direct registration with Anthropic is meant only for cases that need it. One such case is a wrapper script, lifecycle hook, or service that verifies, decodes, or exchanges the session token, checks its format, or sends it to the Anthropic API directly. Other cases include stripping the `Authorization` header, a runner that can't reach the proxy, proxy certificate authorities that only a wrapper script trusts, and sessions that start a runner of their own. The team's hook does need the claims, so it qualifies.

**Applying the fix.**

1. The team reopens the runner's direct access to the Anthropic API, accepting that sessions can reach the API without the proxy while it is open.
2. It starts the runner with `--no-agent-proxy-session-tokens`. Setting `SELF_HOSTED_RUNNER_NO_AGENT_PROXY_SESSION_TOKENS` to `1` is the alternative to the flag.
3. It starts a new session, which is part of the fix.